Hundreds of developers at a telecom field-service vendor use Claude Code, and one day of usage records doesn't fit in a single response. The engineer writing the export tries `page=2`, as she would on many other services.

The Claude Code Analytics API doesn't count pages that way. It handles large datasets with stable, cursor-based pagination. A cursor is an opaque token: the caller copies it from the previous response's `next_page` field and neither builds nor interprets it. The follow-up request repeats the same `starting_at` date and passes the cursor as `page`:

```bash
curl "https://api.anthropic.com/v1/organizations/usage_report/claude_code?starting_at=2025-09-08&page=page_MjAyNS0wNS0xNFQwMDowMDowMFo=" \
  -H "anthropic-version: 2026-10-21" \
  -H "x-api-key: $ANTHROPIC_ADMIN_KEY"
```

The first request carries no `page` value. She can also set `limit`, the number of records per page, which defaults to 20 and goes up to 1000.